**Q: Can someone share a workflow so Claude Code replies when I tag it in issue or PR comments?**

Put this in your repository's `.github/workflows/` directory:

```yaml
name: Claude Code
on:
  issue_comment:
    types: [created]
  pull_request_review_comment:
    types: [created]
jobs:
  claude:
    if: contains(github.event.comment.body, '@claude')
    runs-on: ubuntu-latest
    permissions:
      contents: write
      pull-requests: write
      issues: write
      id-token: write
      actions: read
    steps:
      - uses: actions/checkout@v6
        with:
          fetch-depth: 1
      - uses: anthropics/claude-code-action@v1
        with:
          anthropic_api_key: ${{ secrets.ANTHROPIC_API_KEY }}
```

Because there is no `prompt` input, the Claude Code GitHub Action runs in interactive mode and responds to `@claude` mentions in new issue or PR comments. It assumes that the Claude GitHub App is installed and that an `ANTHROPIC_API_KEY` secret exists. Commenters need write access to the repository, or the run fails.